To gather logs for a Claude Desktop problem report, you can save them from the app as a zip file. Anything you plan to quote in a public issue deserves a read first, since log lines may show file paths along with other information about your environment. To create the zip, open the **Help** menu, go to **Troubleshooting**, and pick the item whose label begins with **Show Logs**.